**Q: How does the Common Room plugin work out whether rep activity led to revenue?**

The Common Room plugin's `roi-attribution` skill begins by agreeing definitions with you: what counts as pipeline, what counts as won, and what "touched" means. Only then does it count Salesforce outcomes and attribute them to rep activity, either by account or by contact. According to the plugin's README, it labels correlation honestly, and it can save the attributed accounts as a segment.

The skill needs Salesforce opportunities mapped into Common Room. Questions such as "How much closed-won have we had since [date]" or "did the [play] lead to pipeline" prompt Claude to load it.